**What an Inference hooks prompt frame reveals about attached files**

If a user attaches a report or a recording, the prompt frame that Anthropic posts before inference gives your AI security server a description and text, without the file's raw bytes. The readable part can be text extracted from a document, a transcript of audio, or metadata for a link, and it is supplied in `text` when available. The original name or path is in `file_name`, the original size in `size_bytes`, and the media type in `media_type`. Inference hooks, offered only to Claude Enterprise organizations, group these fields in a content block of type `attachment`.